`https://api.zoom.us/v2/users/me/meetings` is the endpoint that the SaaS OAuth guide in the partner-built Zoom plugin (Anthropic's knowledge-work-plugins repository) POSTs to when creating a meeting on a user's behalf. The body holds `topic`, `type: 2` for a scheduled meeting, `start_time` and `duration`. The user's access token, held in `req.zoomToken`, goes in a Bearer `Authorization` header.

```javascript
const meeting = await axios.post(
  'https://api.zoom.us/v2/users/me/meetings',
  {
    topic: req.body.topic,
    type: 2, // Scheduled meeting
    start_time: req.body.start_time,
    duration: req.body.duration
  },
  {
    headers: { Authorization: `Bearer ${req.zoomToken}` }
  }
);
```